**Q: I'm new to Kolena. Which tools in its Claude connector deal with Agents and with folders?**

Seven tools cover those two things. An Agent, in Kolena's terms, is a document review codified into rules that are applied to each new lease, invoice or filing. The Kolena connector for Claude has four tools for Agents:

- `kolena_create_agent`
- `kolena_get_agent`
- `kolena_list_agents`
- `kolena_update_agent`

Folders get three:

- `kolena_create_folder`
- `kolena_list_folders`
- `kolena_update_folder`

Both groups have create, list and update tools. Agents additionally have a get tool, `kolena_get_agent`, which has no counterpart among the connector's folder tools.